**Save plugin** is the option on a `SKILL.md` file shown in a Chat conversation that turns the file into a skill, a set of instructions Claude loads for matching tasks. In Claude Desktop for Claude for Government, a user who is allowed to create skills gives Claude existing instructions in Chat, asks for a file named `SKILL.md`, and selects **Save plugin** on the file that Claude shows. Versions earlier than 19.39161.0 call it **Save skill**. On Windows, saving or updating a skill this way needs Claude Desktop 4.16336.0 or later.